**Output paths of oc-status**

The oc-status skill in Anthropic's litigation-legal plugin (anthropics/claude-for-legal) saves its draft status emails to outside counsel as markdown, one email per file, named by the matter's slug inside a dated folder:

```
~/.claude/plugins/config/claude-for-legal/litigation-legal/oc-status/[YYYY-MM-DD]/[slug].md
```

After drafting, it writes a run summary into that same folder:

```
~/.claude/plugins/config/claude-for-legal/litigation-legal/oc-status/[YYYY-MM-DD]/_summary.md
```

The summary records what ran, what was skipped and why.